Kenji, who builds a Model Context Protocol (MCP) server for a 3D-printing farm, remembers a discussion about flagging each tool as "answers now" or "answers later". He wants to put that flag on his print-job tool.

He is recalling proposal #1391, an earlier version of MCP proposal SEP-1686 (Tasks, created 2025-10-20). It covered tool calls only. It introduced an `invocationMode` field on tool definitions to mark a tool as synchronous, asynchronous or both, added dedicated fields to tool call requests and responses, and relied on server-side capability declarations. That design was rejected.

What SEP-1686 adopted is the general task primitive: a request is augmented with a task, and its task ID is used to query state and results. Kenji should look at tasks, checking the current specification, because SEP-1686 is a historical record of the experimental `2025-11-25` feature.